Rework from misaligned intent, rather than tokens or the quality of the model, is claimed to be the largest cost of developing software with AI. Misaligned intent here means a mismatch between the developer's meaning and the agent's output. The claim comes with a note that engineering teams did ship faster thanks to AI coding tools, though speed is not the same as alignment. Both points appear on the page for the claude.com webinar "Plan First, Ship Faster: How CodeRabbit Built Agent Orchestration on Claude."